**Q: I listed `"code_execution_20260521"` as a caller on my tool, but the request still declares the `code_execution_20260120` tool. Will the Claude API treat that as a mismatch?**

It won't. In `allowed_callers`, the array that says who may call a tool, the values `"code_execution_20260120"` and `"code_execution_20260521"` are both accepted and are interchangeable. A request that uses either of those code execution tool versions satisfies a tool that lists either caller, so the dates don't need to line up.

Your tool can keep this line while the request declares `code_execution_20260120`:

```json
"allowed_callers": ["code_execution_20260521"]
```

The reverse pairing works as well. In both cases, response blocks tag the caller as `code_execution_20260120`.